The stream-first pattern in Claude Managed Agents fixes the order of two calls on a session: the SSE (server-sent events) stream is opened, and only then is the user message sent. Its reason is that the stream carries just those events that occur once it is open. In the Java SDK's beta API the order looks like this:

```java
try (var stream = client.beta().sessions().events().streamStreaming(session.id())) {
    client.beta().sessions().events().send(session.id(), EventSendParams.builder()
        .addEvent(BetaManagedAgentsUserMessageEventParams.builder()
            .addTextContent("Summarize the repo README")
            .build())
        .build());
    for (var event : stream) { // direct iteration needs Java SDK 3.3.0+
        // handle each event
    }
}
```